An earnings release more than 3 months old, or a call transcript dated differently from the release, means Claude is told to search again before writing an earnings update. These checks are the third and fourth of four ordered steps, which begin with recording the current date and then web-searching "[Company] latest earnings results". They sit under the warning "TRAINING DATA IS OUTDATED" in the Data Collection phase of earnings-analysis, a skill in Anthropic's GitHub repository anthropics/financial-services.